Getting fresh ID tokens for a user without sending that person through another sign-in depends on an ongoing link between the app and the user's Claude account. Sign in with Claude, currently in beta, calls the record of this link a sign-in connection. Unlinking the app is the action that ends it, and both the user and the app's developer are able to take that action.